**I started a new message thread on the model that handled my fallback, copied all my original parameters, and the request was rejected. That model just answered, so why?**

The fallback attempt might have run with settings different from the ones you sent, so values taken from your first request aren't guaranteed to be valid on that model. Use parameters that the fallback model accepts.

For this route on the Claude API (message threads are in beta), build a create request with the full conversation, set `model` to the `model` value in the `fallback_message` entry of `usage.iterations`, omit `fallbacks`, and keep the `server-side-fallback-2026-07-01` beta header. The API stores the thread right away. It then remains on the fallback model and doesn't return to the one you first requested.